How long does a federated token last, and how is it sent? With Workload Identity Federation on Claude Platform, the reply from `POST /v1/oauth/token` answers both questions in the OAuth 2.0 format of RFC 6749 §5.1. The remaining lifetime is given in seconds as an integer, in `expires_in`. The type never varies from `Bearer`, as `token_type` shows. The credential itself is short-lived, begins with `sk-ant-oat01-`, and is found in `access_token`, whose value fills the header below.

```
Authorization: Bearer <token>
```